Qonto's Model Context Protocol (MCP) server lets customers connect their own Qonto data directly to Claude and build their own tools. According to Qonto, some customers made subscription-audit dashboards to cut what they don't use. Within weeks of launch, one user pulled his transactions, balances, labels and invoices into Claude, sorted flows across eleven business categories, and built live cash, burn and runway indicators. Another user sends a meeting transcript to Claude, which creates a quote on Qonto that goes directly to the client.